**Q: OK, my MCP server returned a task. What does Claude Code send next, and what shape should my reply have?**

Right after the task answer, Claude Code sends `tasks/get` with `{ "taskId": ... }`, then repeats that request once per poll interval. The MCP tasks extension requires each response to carry `"resultType": "complete"`, plus `taskId`, `status`, `createdAt`, `lastUpdatedAt`, and `ttlMs`. `ttlMs` may be `null`. `statusMessage` and `pollIntervalMs` are optional.

Don't reuse `"task"` here: that `resultType` belongs to the original `tools/call` answer. Progress is conveyed by `status`, so a job still running replies like this:

```json
{
  "resultType": "complete",
  "taskId": "build-7f3a9c2e",
  "status": "working",
  "createdAt": "2026-10-22T14:03:07Z",
  "lastUpdatedAt": "2026-10-22T14:03:07Z",
  "ttlMs": null
}
```